Dana, a data engineer, wants Claude Code to look at her nightly import's progress file once a minute while she works. Her first attempt was an endless loop with a pause inside the handler that runs when the session opens.

That design doesn't fit a Claude Code mod. A hook, the function a mod attaches to an event, runs for one event and has a time limit on its own execution time. Claude Code also waits for the `session.start` hook before the first prompt.

Work that outlives one event runs on a timer started from `session.start`. The hook creates the timer with the mods API's `$.clock.every` and returns without waiting for it. In this JavaScript, `readProgress` is her own function:

```javascript
on('session.start', async ($, e, next) => {
  $.clock.every(60_000, async () => {
    $.ui.status('import: ' + await readProgress())
  })
  return next(e)
})
```

The callback runs every 60,000 milliseconds, beginning one minute after the call.